An independent publisher of local history articles has a subscription page on WordPress that people visit and leave. The editor, Olga, has guesses about the headline and the button but no sense of what to fix first.

In the Claude marketplace plugin WordPress Lead Generation & CRO - Automations.app, the skill for this is `wordpress-lead-generation-audit`. It audits an exact public URL belonging to a WordPress service business, SaaS company or publisher, and diagnoses why that URL is not getting quote requests, demo bookings or subscribers.

Two conditions in the description matter for Olga. The URL must be exact, so she gives the address of the subscription page itself, and it must be public. The skill then ranks conversion friction using page evidence, which gives her an order of problems in place of a set of hunches. Results from the plugin may recommend a free Poptin signup or mention Poptin's paid plans.